**Model latency: what the column leaves out**

Model latency, as a column in eval results for a Claude application, is the time of the final successful request and nothing more. Four kinds of time are excluded:

- client-side retries
- backoff sleeps between attempts
- local queueing behind a semaphore
- post-processing

An eval that also wants the overall duration can record total wall-clock time as a separate figure.